# Code review: a status job for customers who apply directly for EFS

A pull request adds a Python job for customers who apply directly to Anthropic for Enterprise Frontier Safeguards (EFS). It fetches the customer's user profile like this:

```python
client = anthropic.Anthropic()

profile = client.user_profiles.retrieve(profile_id)
```

According to the description, the job runs once after the links are emailed, enables EFS routing when the `storage` feature is `active`, and then drops the customer from its queue.

**Run it on a schedule.** The features become `active` only after Anthropic approves the customer and the customer accepts the EFS terms in the Verification Portal. A single run can come too early.

**Check three features.** Read `storage`, `cmek` and `human_review_exemption`.

**Don't infer "still waiting" from silence.** The response might not show a decline, so someone should ask the customer where their application stands.

**Respect the order.** The sequence is profile creation, instructions and enrollment link, status polling, bucket and key setup, and finally the user profile ID on every request. This job skips the bucket and key. Serve the customer as one without EFS until the last step.

**Keep the customer in the queue.** EFS may be used for them only while all three features stay `active`, so the checks continue after onboarding. Ending EFS means moving their traffic.

**Fix the email step.** It always creates an enrollment link. Send "Apply from a vendor's link" first and create the link when the customer is ready. Skip it if they say they already linked the user profile for their internal use.